**Why not bundle five fixes per round and rerun only the failing cases?**

*Seems faster than what Claude proposed for our eval hill-climbing loop.*

The example approach for the loop does neither, and knowing which change produced which effect is part of what makes hill-climbing work. In each round, a fresh analyzer reads the train traces (transcripts of the cases set aside for iterating) and proposes one change. That change is applied, the full set is rerun, and a status table is posted.

Economy comes from choosing what earns a round. The example runs 8 rounds at most and spends them only on changes big enough to show above the eval's noise floor, such as a new rule or a rewritten section. A reworded line doesn't qualify.